`client.files.download()` in the Anthropic Python SDK fetches a generated file from the Claude Files API. It takes the `file_id` of a file that skills or the code execution tool created. That ID appears in the `bash_code_execution_tool_result` content block of the Messages response that created the file. The returned object has a `write_to_file` method for saving the content:

```python
file_content = client.files.download(file_id)

file_content.write_to_file("downloaded_file.txt")
```